The Bedrock check in the `claude-for-msft-365-install` setup guide takes two prompts. In the Bedrock console playground, the admin sends a test prompt to a Claude 4.5+ model (Opus 4.7+ or Sonnet 5 for Outlook), then sends a second one 15 minutes later and confirms that it also gets a reply. This is repeated once for each model that Claude Office add-in users should be able to pick. AWS completes the Marketplace subscription in the background, so a first prompt can answer even if the subscription then fails, for example when the account has no valid payment method for AWS Marketplace.